**What can I already read from the first event of a Claude stream, and what has to wait?**

*I'd like to write a database row as soon as the response begins.*

The first Messages API event, `message_start`, holds a `message` object with an `id`, `"role": "assistant"` and the `model`, so those can go into your row immediately. Its `content` is an empty array, and both `stop_reason` and `stop_sequence` are null at that point. The reason the reply ended comes close to the finish, in a `message_delta` event:

```sse
event: message_delta
data: {"type": "message_delta", "delta": {"stop_reason": "end_turn", "stop_sequence":null}, "usage": {"output_tokens": 15}}
```

Update the row from `delta.stop_reason` when that arrives. The token counts in the `usage` field of `message_delta` are cumulative.